**feature-risk-assessment: source attribution tags**

The feature-risk-assessment skill in the product-legal plugin of Anthropic's claude-for-legal repository tells Claude to tag every citation under Regulatory landscape and Precedent with where it came from:

- `[Westlaw]`, `[CourtListener]`, `[regulator site]` or the MCP tool name, for citations retrieved from a legal research connector
- `[web search — verify]`, for web-search citations
- `[model knowledge — verify]`, for citations recalled from training data
- `[user provided]`, for citations from the feature team